**Meeting notes on one side, a question on the other**

An app that searches meeting notes embeds two kinds of text: the notes themselves and whatever a user asks about them. Voyage AI's Python client distinguishes the two with one argument:

```python
import voyageai

vo = voyageai.Client()
notes = ["The launch moved to May.", "Hiring plans were approved."]
query = "When is the launch?"

doc_embds = vo.embed(notes, model="voyage-4", input_type="document").embeddings
query_embd = vo.embed([query], model="voyage-4", input_type="query").embeddings[0]
```

The searchable notes get `"document"` and the question gets `"query"`. The question travels in a one-element list, so `[0]` retrieves its vector. The argument separating the two calls is `input_type`.